**Preparing an EKS node group for Managed Agents sandboxes**

To run the sandbox pods of self-hosted Claude Managed Agents under gVisor on Amazon EKS, the operator prepares the nodes and the chart handles the RuntimeClass. On the operator's side, a node group is labeled `cma.anthropic.com/sandbox-node=true` and tainted `cma.anthropic.com/sandbox-node=true:NoSchedule`, and gVisor's runtime is registered with containerd. The handler's name matters, because the chart points its `gvisor` RuntimeClass at a containerd handler named `runsc`.